A bold title at size 14 and axis labels at size 11 are marked "Always include" in a matplotlib and seaborn template:

```python
ax.set_title('Clear, Descriptive Title', fontsize=14, fontweight='bold')
ax.set_xlabel('X-Axis Label', fontsize=11)
ax.set_ylabel('Y-Axis Label', fontsize=11)
```

Earlier lines choose the style and palette and create the `ax` object, with `plt` standing for `matplotlib.pyplot` and `sns` for seaborn:

```python
plt.style.use('seaborn-v0_8-whitegrid')
sns.set_palette("husl")
fig, ax = plt.subplots(figsize=(10, 6))
```

This template is the one Claude follows in the create-viz skill of Anthropic's Data Analyst plugin, published in the knowledge-work-plugins repository.